**`ant apply .` as one-time setup for the Modal demo**

`ant apply .` is the one-time setup command for the Modal demo in `anthropics/claude-quickstarts`, run from `managed-agents/self-hosted-sandboxes/webhook-demo/`. It reads the agent from `agents/webhook-demo.md` and the environment from `environments/webhook-demo.yaml`, shows the plan, and creates both once you approve. Their IDs are recorded in `claude-lock.json`. Afterwards, a key for the new self-hosted environment is minted in the Console under Environments -> the environment -> Keys. The five webhook-started providers share this directory, so the command is run once whichever of them you deploy.